**Troubleshooting: an MCP tool returns a different result schema than before**

**Symptom.** Client code written against one result from a Model Context Protocol (MCP) tool stops working on a later result. The tool and the inputs are unchanged, yet the structure of the returned data differs.

**Cause.** This is a recognized gap. The charter of the MCP Core Primitives Working Group, first published on 2026-11-11, says that client implementations have no stability guarantee for tool result types. The same tool and inputs can yield different result schemas in three ways: across calls, across time and across clients. A colleague who runs another client and sees a different schema may be meeting the same gap.

**What the planned work covers.** The group tracks the issue as "tool result stability", and the work has three parts:

- defining what stability means for a result type;
- giving that type an identity that clients can compare and pin;
- deciding how compatible and breaking schema changes are classified and signalled.

**Status.** These items describe work in scope and are not yet protocol features. In the initial charter of 2026-11-11, tool result stability stood at "Problem statement seeking feedback", with its target date still to be confirmed. The same charter listed tool result shape as "Problem statement approved" and left the status of tool result audience to be confirmed, and neither had a target date.

**Who leads it.** David Soria Parra (Anthropic, GitHub @dsp-ant) champions the stability item and is one of the group's two leads. The other lead, Kurtis Van Gent (Google, GitHub @kurtisvg), champions tool result shape.